Members of a pottery studio ask Claude about glaze recipes through a PHP site, and the lookup tool returns pages of firing notes. The developer wants those notes cached but can't find a place to alter what the SDK sends back after a tool runs.

The PHP SDK's tool runner (beta) has no callback for changing the `tool_result` block it generates. To add a field such as `cache_control`, which enables prompt caching, run the tool yourself for each tool-use block and build the result, taking `tool_use_id` from `$block->id`:

```php
foreach ($runner as $message) {
    $toolResults = [];
    foreach ($message->content as $block) {
        if ($block instanceof \Anthropic\Beta\Messages\BetaToolUseBlock) {
            $toolResults[] = [
                'type' => 'tool_result',
                'tool_use_id' => $block->id,
                'content' => $searchDocuments->run($block->input),
                'cache_control' => ['type' => 'ephemeral'],
            ];
        }
    }
    if ($toolResults !== []) {
        $runner->pushMessages(
            ['role' => 'assistant', 'content' => $message->content],
            ['role' => 'user', 'content' => $toolResults],
        );
    }
}
```

`$searchDocuments` is the studio's tool. Pushing messages skips the runner's auto-append for that turn.